Suppose you open a repository whose `.claude/settings.json` turns a plugin on, and the **Errors** tab of `/plugin` in Claude Code says `Plugin "<name>" not cached at <path>`, meaning no usable copy was found. Look up the plugin's key under `enabledPlugins` in that file, go to the project in your shell, and install at project scope with that key. Afterward, enter `/reload-plugins` in your session. The install command for this case carries the `--scope project` flag:

```shell
claude plugin install <name>@<marketplace> --scope project
```